**We run a fund too, and I'm curious: what Claude Cowork workflows were people at Airtree pitching to build next?**

Airtree Partner Jackie Vullinghs named three ideas proposed so far for the firm's planned internal Claude Cowork hackathon. The first was a portfolio snapshot portal that would give anyone in the firm an instant read on a company's performance and key updates. The second was a travel briefing tool that would automatically compile everything a person needs to know about the meetings and events in their itinerary. The third was automating fund analysis reporting to capture movements across periods, explain what drove the changes and produce the summary reports needed for quarterly and half-yearly reviews.